**Q: I heard there's now a web console for running Claude Desktop on third-party clouds. When did that come out, and is it finished?**

Anthropic announced it on September 8, 2026, and it was released in beta. The tool is the Enterprise Admin Console, a web console from which admins of Claude Desktop on third-party clouds can manage the app. "Third-party clouds" here refers to deployments whose model requests go to an inference provider on Amazon Bedrock, Google Cloud, or Microsoft Foundry. The console is optional, so an organization with such a deployment can choose whether to adopt it.